**The `image` content block in the Claude Messages API**

An `image` content block is how a picture travels to Claude in a Messages API request. The block has `"type": "image"` and a `source` object that supplies the picture. It sits in the `content` array of a `user` message, where it can share space with `text` blocks, because Claude reads text and images alike. The following Python dictionary is one such message:

```python
{
    "role": "user",
    "content": [
        {
            "type": "image",
            "source": {
                "type": "url",
                "url": "https://platform.claude.com/docs/images/vision-example.jpg",
            },
        },
        {"type": "text", "text": "What is in the above image?"},
    ],
}
```